**I just joined our on-call rotation and a teammate mentioned there's a PagerDuty connector for Claude. I assumed it only shows you incidents and can't change anything. Is that right?**

No, it goes beyond viewing. The PagerDuty connector's listing in the Claude marketplace names four things you can do with your PagerDuty account: manage incidents, create services, schedule overrides, and track on-call rotations. Creating a service and scheduling an override both make changes in PagerDuty, so the connector is more than a read-only window. For someone who has just joined a rotation, the on-call items on that list are tracking the rotations and scheduling overrides.